**Linking raw HTTP Claude API calls to an OpenTelemetry trace (Ruby)**

A Ruby program that reaches the Claude API through raw HTTP or some client other than the Anthropic SDK can still tie API spans to its own traces. The request headers have to carry the trace context of the span that is currently active, meaning the data that identifies it and its trace. OpenTelemetry's `TraceContext` text map propagator adds it through `inject`, where `headers` holds the outgoing request's headers.

```ruby
OpenTelemetry::Trace::Propagation::TraceContext.text_map_propagator.inject(headers)
```